Amazon Bedrock, Google Cloud's Agent Platform, Microsoft Foundry, an LLM gateway and a custom base URL are all ways to run Claude Code that stay available in a Claude Enterprise organization with the HIPAA configuration applied. Sessions that take these routes run without the configuration and aren't covered under the organization's Business Associate Agreement (BAA) with Anthropic, so protected health information must be kept out of them. Coverage for Claude Code (local mode) requires a direct connection to Anthropic.